**Before I write a parser: what does one plugin look like in the list response?**

Each item in `data` from List Plugins (`GET /v1/organizations/plugins`), a Claude API endpoint for Claude Enterprise organizations, is a Plugin object. In the example response, `type` is `"plugin"`, `id` is prefixed `plugin_`, and version IDs are prefixed `pluginver_`. An abridged sample:

```json
{
  "id": "plugin_01JyHfbRkZvD1gW7oTqXc3Ne",
  "type": "plugin",
  "name": "code-review-helper",
  "display_name": "Code Review Helper",
  "components": [{"description": "description", "name": "review-pr", "type": "skill"}],
  "latest_version_id": "pluginver_01KaZmQpRsTuVwXyZ2b4c6d8",
  "served_version_id": "pluginver_01K9wPcHd4Rm2Tx8Vq6Ln3Sb",
  "served_version_pinned": true
}
```

The full example also carries fields such as `description`, `content_scan`, `created_by`, `marketplace_id`, `owner`, `reach`, `manifest_version` and `organization_installation_preference`.